**Q: First day with the Claude API. Could someone show me a complete Python call that has Claude Sonnet 5.5 think before it answers?**

Install the Anthropic Python SDK with `pip install anthropic`, set your API key in the `ANTHROPIC_API_KEY` environment variable, and send this extended thinking request:

```python
import anthropic

client = anthropic.Anthropic()
response = client.messages.create(
    model="claude-sonnet-5-5",
    max_tokens=16000,
    thinking={"type": "adaptive", "display": "summarized"},
    output_config={"effort": "xhigh"},
    messages=[{"role": "user", "content": "Order talks A, B, C so that A comes before C. List every valid ordering."}],
)
```

Here `"adaptive"` lets Claude Sonnet 5.5 decide how much to think, which can be not at all. The `"summarized"` setting returns a summary of the thinking instead of the empty text of the default `"omitted"`. Effort `"xhigh"` steers how hard the model thinks (the default is `"high"`), and `max_tokens=16000` leaves headroom because thinking tokens count toward it.